**When an agent loop on the Claude API should skip a tool call**

An agent loop that executes every well-formed tool call it finds in a Claude Messages API response can run a call from a refused request. The reason is ordering: a `tool_use` block may be finished first, with the refusal arriving afterward. The response then no longer ends with `tool_use` as its stop reason. Before running anything, the loop should read `stop_reason` and leave the tool call unexecuted if it finds this value:

```json
{"stop_reason": "refusal"}
```